**Finding Claude's temporary working files from a hook**

Claude stores temporary working files for a Claude Code session in a scratchpad directory. A hook (a handler triggered automatically by a lifecycle event) can locate that directory from its JSON input, where the path appears as `scratchpad_dir` starting with v2.1.257. Scripts should not assume the key is always there: Claude Code leaves it out if the temp directory is unavailable or if the session doesn't have a scratchpad.

```json
{
  "session_id": "abc123",
  "scratchpad_dir": "/tmp/claude-1000/.../scratchpad"
}
```